**My Python revoke call for Sign in with Claude failed, and then `response.json()` threw too. How should the error branch look?**

Catch `ValueError` for a body that isn't JSON, and report only the status and error code so that the response body stays out of logs. Here `response` is the `httpx` result of posting to `https://auth.claude.com/v1/oauth/revoke`, the endpoint that unlinks a user from your app:

```python
if not response.is_success:
    try:
        error = response.json().get("error")
    except ValueError:
        error = None
    code = error if isinstance(error, str) else ""
    raise RuntimeError(f"Revoke failed: {response.status_code} {code}")
```

The `isinstance` check keeps `error` only when it's a string, and otherwise the code is left empty. Signing in with Claude is a Beta Service, so the endpoint's behavior can change during the beta.